A freelancer is building a desktop tool for a yoga instructor's online classes. Her code requests entry to the Zoom call and, on the very next line, sets up the microphone, camera and attendee list. She is unsure whether that setup belongs there.

The Zoom plugin in Anthropic's knowledge-work-plugins GitHub repository, a partner-built plugin, puts it later. In its Join Meeting Pattern for the Electron Meeting SDK, the app calls the join/start meeting API, then waits for in-meeting callbacks, and only then initializes controllers. The controllers listed are audio, video, chat, share and participants, and the pattern calls for initializing the ones that are required. For the yoga classes, she would move her setup so that it runs after the in-meeting callbacks arrive, and initialize audio, video and participants, adding chat or share if the app needs them.